Putting an Amazon Bedrock ARN in the `model` input and nowhere else gets it refused by the Claude Security GitHub Action. The accepted arrangement sets `model: opus`, places each ARN in its own model's input line, either `default_opus_model` or `default_sonnet_model`, and lists each ARN in the IAM policy of the job's role. This is how the plugin's vulnerability scans use Bedrock application inference profiles.